While building a report on team spending caps, a platform engineer at a logistics firm notices that each row has two similar-looking nested blocks and wonders whether he must write separate handling for each. He does not need two designs. In the `anthropic_beta_effective_spend_limits` data source of the Anthropic Terraform provider (public beta), the nested schemas under `items.scope` and `items.source` mirror each other. A variant has the same read-only attributes in both blocks, or none in both:

```
organization           (no attributes)
organization_service   service
rbac_group             rbac_group_id
seat_tier              seat_tier
usage_tier             (no attributes)
user                   user_id
workspace              workspace_id
```

So `items.scope.workspace.workspace_id` has a counterpart in `items.source.workspace.workspace_id`, and `organization` is empty on both sides. Since the provider is beta software, breaking changes may later require him to update his configuration.